**My teardown script cancels and then archives every Claude Managed Agents dream in a batch. Some cancels return 400, yet repeats on other dreams pass quietly. What's the rule?**

It depends on the state that each dream is already in. Dreams (research preview) are asynchronous memory-reorganizing jobs, and two repeats are harmless: canceling a dream that is already `canceled`, and archiving a dream that is already archived. Both are idempotent no-ops.

The 400s come from canceling dreams that ended as `completed` or `failed`. Have the script check the status first, as in this Python version:

```python
dream = client.beta.dreams.retrieve(dream.id)
if dream.status in ("pending", "running"):
    client.beta.dreams.cancel(dream.id)
client.beta.dreams.archive(dream.id)
```

A dream that is `completed` or `failed` is already terminal, so it can go straight to archive.